Sofia maintains a Windows desktop utility that already reads Claude Code policy from the registry at startup. She notices an extra `reg.exe` process whenever the utility checks configuration and would rather reuse the strings she has.

The check is `resolveSettings()`, an alpha function of the TypeScript Agent SDK whose API may change before stabilization. On native Windows, with Agent SDK v0.3.345 or later, it accepts `options.readRegistryPolicy`, a synchronous function of type `() => { hklm: string | null; hkcu: string | null } | undefined`. The function returns the string in the policy registry value named `Settings` from each hive, so the SDK doesn't start `reg.exe`. A hive with no value gets `null`.

```typescript
import { resolveSettings } from "@anthropic-ai/claude-agent-sdk";

async function check(hklm: string | null, hkcu: string | null) {
  return resolveSettings({ readRegistryPolicy: () => ({ hklm, hkcu }) });
}
```

If the function returns `undefined` or throws, the SDK starts `reg.exe` after all.